A custom widget in Claude for iOS (beta on Pro, Max, and Ultra plans) starts in one of two ways. The first is a request in a chat, such as "Make me a water tracker widget." The second is a template, found in Settings > Widgets in the Claude app. Incognito chats can't make widgets. The best results come from the newest Opus or Sonnet model.